**Grain in the Claude marketplace: an overview**

Grain is a meeting plugin offered in the Claude marketplace on claude.com under the tagline "Put your meetings to work", and it can be added to Claude from its listing. According to that listing, Grain captures and transcribes meetings in the places where people hold them: Meet, Zoom, Teams, Slack and more.

The listing describes what Grain builds from those meetings as an "AI Meeting Data Layer". That layer consists of three kinds of material: transcripts, notes and enriched context. Claude draws on it to power the user's work, the listing says.

Claude reaches individual meetings through tools, which are the named operations that the plugin makes available. Five of them list or retrieve meetings. Two produce lists, `list_meetings` and `list_attended_meetings`, and three fetch material, `fetch_meeting`, `fetch_meeting_notes` and `fetch_meeting_transcript`.

Example prompts in the listing show the kind of request Grain is meant to support. One concerns a single client across many calls: "Draft a proposal for AcmeCo using context from every call we've had with them." Another looks for patterns in research sessions: "What pain points came up most across our user interviews this month?" A third helps someone catch up after an absence: "Summarize the team meetings I missed this week and flag anything I should weigh in on." Each of the three requests draws on several meetings at once.